**Q: I'm new to Anthropic's Small Business plugin. If I ask for a report every Monday, what is Claude supposed to do?**

That depends on the runtime, the environment Claude is running in, because the plugin has no scheduler of its own. The plugin's chain-seams guide gives two paths. Where the runtime provides real scheduled tasks, Claude is to create one and confirm what it will do and when, for example: "Set. Monday 7am, and it will land in this chat." Where it does not, Claude is to say so plainly and offer a recurring calendar block that reminds you to run the task, such as a 7am Monday block reading 'run the report pack'. You then trigger the run with one message.